**Our deploy script builds agent updates from a config file and skips any key that's absent. If we delete the advisor entry from the file, is the advisor gone?**

No, it stays. In Claude Managed Agents (beta), an agent that already has the `multiagent_20261001` type keeps the stored value of any setting that an update omits. An absent `advisor` key therefore means "no change", and the session's primary thread can still consult the advisor model.

Removal has to be explicit, so keep the key in your file and give it the disabled form:

```json
{
  "multiagent": {
    "type": "multiagent_20261001",
    "advisor": { "type": "disabled" }
  }
}
```

The same rule works in your favor for the other settings: `subagents` and `workflows` don't need to be repeated in that update.